Setting up a source, checking processing status, searching documents and retrieving documents are four capabilities that one Claude marketplace plugin makes reachable over MCP, the Model Context Protocol. That plugin is Unstructured Foundation. In the words of its claude.com listing, it "Provides MCP access to source setup, processing status, document search, and document retrieval."